**The user turn that carries `tool_result` blocks on Claude Sonnet 5.5**

The user message holding `tool_result` blocks is also the right home for anything the user typed mid-turn. For Claude Sonnet 5.5, arrange the content in this order:

```text
user message:
  tool_result block(s)
  text block: the user's words, after the last tool_result
mid-conversation system message:
  harness notice, such as a reminder (if any)
```

A harness notice stays in its own system message after the user's words and never shares a block with them. This layout helps keep the model from reading the user's input as a possible prompt injection.